# Small edits that distort a Claude eval report, and safer alternatives

The table covers four harmless-looking edits to an eval in the `/claude-api build-eval` format. `results.jsonl` holds one row per case, and `.claude/hillclimb/<flow>/_state.json` declares metric ids and labels under `metrics`.

| Edit | Consequence | Alternative |
|---|---|---|
| Moving an always-passing binary format check to the top of `metrics` | It becomes the headline | List the metric you care about first |
| Labelling a metric "Accuracy (strict, % of cases)" | The legend clips it with an ellipsis | Use "Accuracy" and define it in `metrics.md` |
| Dropping `judge_model` and `judge_usage` from rows | Up to half of real cost is hidden | Record both on model-graded rows |
| Downgrading a model mismatch to a log message | Substituted responses get scored | Fail the attempt loudly |

**Headline.** The report selects the first `kind: "binary"` metric, falling back to the first entry when there is no binary one. That choice drives the Summary tab, the lite report, the trajectory file and `--verify`.

**Labels.** Fourteen characters is the ceiling for the full viewer's legend. Units and qualifiers go to `metrics.md` along with definitions.

**Judge spend.** When a model grades the outputs, `cost_usd` is the sum of `model` × `usage` and `judge_model` × `judge_usage`, and the second term exists only if the rows supply it.

**Served model.** An alias resolving to its documented snapshot is acceptable. Beyond that, a response whose `model` differs from the request signals something like a provider fallback or capacity reroute, and the comparison no longer holds. Because such a fallback may not surface in the response at all, check aggregate usage against the provider's usage or billing records where available.